`workspace:write` is a classic Zoom OAuth scope, meaning a named permission that a Zoom app can be granted. The partner-built Zoom plugin in Anthropic's `anthropics/knowledge-work-plugins` repository lists it in `skills/oauth/references/classic-scopes.md`, a reference drawn from Zoom's developer documentation. Its description reads "Edit workspace reservation information". Four APIs are associated with it: Update workspace settings, Create a reservation, Update a reservation and Delete a reservation.